**What makes a good few-shot example for a Claude prompt? Mine are all near-copies of one typical case.**

Near-copies miss one of the two content qualities to aim for. Few-shot examples, the samples you include in a prompt to show the output you want, should be both relevant and diverse.

Relevant means that each example closely mirrors your actual use case. Diverse means that the set covers edge cases and varies enough that Claude doesn't pick up patterns you never intended. Keep your typical case, then replace the near-duplicates with samples that still reflect real usage but differ from one another and include the unusual inputs.

Claude can help with the check: ask it to evaluate your examples for relevance and diversity. These criteria apply to current Claude models, including Claude 4.6 and later models and Claude Haiku 4.5.